**How to learn coding workflows on Claude Managed Agents**

Four notebooks in the `managed_agents` directory of anthropics/claude-cookbooks put an agent to work on code using Claude Managed Agents, Anthropic's hosted runtime for stateful, tool-using agents. The guided tutorials have no strict reading order, so the sequence below is one workable path.

1. **Begin with a failing test suite.** Open `CMA_iterate_fix_failing_tests.ipynb`, the entry point. An agent does, observes and fixes until a buggy package passes its tests. You meet the agent, environment and session concepts, file mounts, and the streaming event loop.

2. **Ground the agent in code it has not seen.** `CMA_explore_unfamiliar_codebase.ipynb` works in an unfamiliar codebase where a stale-doc trap has been planted. Read its sidebar to see how `sessions.resources.add` attaches resources to a session that is already running.

3. **Carry a change through to merge.** In `CMA_orchestrate_issue_to_pr.ipynb` the chain is issue → fix → PR → CI → review → merge, run through a mock `gh` CLI. You practise multi-turn steering and recover mid-chain from a CI failure and from a review comment. To work against a real repo, follow the sidebar that replaces the file mount with a `github_repository` resource; that sidebar needs `GITHUB_TOKEN` set.

4. **Let the repository supply skills.** `CMA_use_skills_from_a_repo.ipynb` shows skills found in the root `.claude/skills/` directory of a mounted repository when the session starts, with no `skills` field on the agent. Study the layout the scanner expects, the read-then-follow protocol, and three lifecycle rules: the skill cap, the single scan, and lazy nested discovery. This notebook also needs `GITHUB_TOKEN`.